# Migration note: moving web search from the Messages API to Managed Agents

A team has an assistant that calls `/v1/messages` with Claude's web search tool, the feature that answers questions from current web pages, and plans to rebuild it on Managed Agents. Three things need checking: the platform, how the tool is enabled, and which settings carry over.

**Platform.** Both APIs offer web search on all models when you use the Claude API, Claude Platform on AWS, or Claude Models on Google Cloud (Anthropic managed). A team on any of these three can make the move without changing platform.

**Enabling the tool.** In the Messages API, search is opt-in: the request's `tools` must contain a `web_search` tool. Managed Agents bundles web search into the agent toolset, and once that toolset is added, search is on by default. An agent given the toolset for another purpose therefore has web search as well.

**Settings.**

| Setting | Messages API | Managed Agents |
| --- | --- | --- |
| Domain lists | On the `web_search` tool | On the toolset's `web_search` entry |
| `user_location` | On the `web_search` tool | On the toolset's `web_search` entry |
| `max_uses` | On the `web_search` tool | Not available |

Besides `max_uses`, Managed Agents does not offer `citations` or `cache_control` for web search.

**Consequence for this team.** Its domain lists and `user_location` move to the toolset's `web_search` entry. Its `max_uses` value has no place to go. If the design depends on that setting, that part of the product should stay on the Messages API, where the setting exists.